A photo studio's client portal sends Claude quick one-off requests for gallery titles and also runs a longer shoot-planning chat on a beta feature. To dodge an ambiguity error, the developer was about to split one small C# class across two files.

An alias keeps everything together. Anthropic's C# SDK defines `MessageCreateParams` in both `Anthropic.Models.Messages` and `Anthropic.Models.Beta.Messages`, and importing both plainly causes compiler error CS0104. The fix imports the beta namespace normally and aliases the non-beta one:

```csharp
using Anthropic.Models.Beta.Messages;
using NonBeta = Anthropic.Models.Messages;

var titleParams = new NonBeta.MessageCreateParams
{
    Model = "claude-opus-5-6",
    MaxTokens = 16000,
    Messages = [new NonBeta.UserMessageParam { Content = "Title this beach gallery." }],
};
var title = await client.Messages.Create(titleParams);
```

Non-beta types carry the `NonBeta.` qualifier. An unqualified `MessageCreateParams` in the same file resolves to the beta class, the one for `client.Beta.Messages.Create`.